**Decision Guide: Choosing a Helper or Delegate in the Zoom Video SDK for Linux**

The Zoom plugin for Claude, kept in Anthropic's knowledge-work-plugins repository, describes several SDK objects in its Linux architecture guide. A helper gives access to a feature, and a delegate is an interface that the application implements because the SDK communicates through callbacks. The goal determines which one to use.

**To reach a feature of the SDK,** call a getter on the `IZoomVideoSDK` object. The choices are `getAudioHelper()`, `getVideoHelper()`, `getShareHelper()`, `getChatHelper()`, `getRecordingHelper()`, `getLiveStreamHelper()` and `getLiveTranscriptionHelper()`. They return typed pointers, for example `IZoomVideoSDKAudioHelper*` and `IZoomVideoSDKLiveTranscriptionHelper*`.

**To hear about SDK events in general,** write a class that derives from `IZoomVideoSDKDelegate` and register it on the main SDK object:

```cpp
video_sdk_obj->addListener(new MyDelegate());
```

**To receive raw audio,** stay in that main delegate and pick a callback. Mixed audio comes through `onMixedAudioRawDataReceived(AudioRawData*)`. Audio for each user comes through `onOneWayAudioRawDataReceived(AudioRawData*, IZoomVideoSDKUser*)`, whose second argument is the user.

**To receive raw video or share data,** implement a different interface, `IZoomVideoSDKRawDataPipeDelegate`. Its `onRawDataFrameReceived(YUVRawDataI420* data)` callback hands over YUV420 frames, and `onRawDataStatusChanged(RawDataStatus status)` indicates video going on or off.

**To send custom audio,** build a virtual microphone by implementing `IZoomVideoSDKVirtualAudioMic`. Keep the pointer passed to `onMicInitialize(IZoomVideoSDKAudioSender* sender)` for later sending. Begin sending audio frames in `onMicStartSend()`, halt in `onMicStopSend()`, and set the stored sender back to `nullptr` in `onMicUninitialized()`.

Incoming audio and incoming video therefore take different paths: raw audio callbacks belong to the main event delegate, while raw video and share frames go to the pipe delegate.